Two colleagues want to try Claude before adding product description drafting to their Java inventory tool. Both have saved the Claude API Java quickstart program, but one uses Gradle and the other Maven, and neither is sure how to launch it.

The program, which calls Claude through the Anthropic Java SDK, is a file named `QuickStart.java` with a top-level `static void main()`. It sits in the Java source directory, usually `src/main/java/`, and needs JDK 25 or later. Each build tool has its own launch command.

With Gradle, where `build.gradle.kts` applies the `application` plugin and sets `mainClass = "QuickStart"`:

```bash
gradle run
```

With Maven, the main class is named on the command line, and the same command compiles the code first:

```bash
mvn compile exec:java -Dexec.mainClass=QuickStart
```